To paint a converted Zoom Video SDK raw frame into a Windows window with GDI, an app stretches the whole frame, from `0, 0` to `width, height`, onto the window's entire client area. The steps are to obtain `hdc` through `GetDC(hwnd)`, describe the pixels in a `BITMAPINFO` named `bmi`, measure the window, draw, and release the handle:

```cpp
RECT rect;
GetClientRect(hwnd, &rect);

StretchDIBits(hdc,
    0, 0, rect.right, rect.bottom,  // Destination
    0, 0, width, height,             // Source
    rgbBuffer, &bmi,
    DIB_RGB_COLORS, SRCCOPY);

ReleaseDC(hwnd, hdc);
```

The partner-built Zoom plugin in Anthropic's knowledge-work-plugins repository wraps this sequence in a function called `RenderToWindow(rgbBuffer, width, height, hwnd)` in its Windows Video SDK guide.